`content.count(old_text)` decides the outcome in a safe Python version of `str_replace` for the Claude API's text editor tool (`str_replace_based_edit_tool`). After the file is read as UTF-8, a count of 0 returns "Error: No match found", a count above 1 returns `f"Error: Found {count} matches"`, and only a count of exactly 1 leads to a write.

```python
def safe_replace(file_path, old_text, new_text):
    """Replace text only if there's exactly one match."""
    with open(file_path, "r", encoding="utf-8") as f:
        content = f.read()

    count = content.count(old_text)
    if count == 0:
        return "Error: No match found"
    elif count > 1:
        return f"Error: Found {count} matches"
    else:
        new_content = content.replace(old_text, new_text)
        # Write ? for invalid Unicode, since an error here would leave the file empty
        with open(file_path, "w", encoding="utf-8", errors="replace") as f:
            f.write(new_content)
        return "Successfully replaced text"
```